HireOtto Marketing Skills, a plugin in the Claude marketplace, includes four connectors, each tied to its own host. Hireotto Ga4 connects to ga4.hireotto.com. Hireotto Google Ads connects to googleads.hireotto.com. Hireotto Linkedin Ads connects to linkedinads.hireotto.com, and Hireotto Tag Manager connects to tagmanager.hireotto.com.